`data_residency` is the data residency configuration of `anthropic_beta_workspace`, a resource in the Anthropic Terraform provider. It has three arguments, all optional: `allowed_inference_geos` (List of String) for the permitted inference geos, `default_inference_geo` (String) for the geo applied when requests omit one, and `workspace_geo` (String) for the region of workspace data storage. This example spells out the default values:

```terraform
data_residency = {
  allowed_inference_geos = ["unrestricted"]
  default_inference_geo  = "global"
  workspace_geo          = "us"
}
```